On his first day at a logistics firm, Ilya installs Claude Code on his work laptop and tries to sign in. The login fails with a certificate error. The same steps worked at home, and a colleague mentions that the office network sends traffic through a company proxy.

Claude Code 2.1.73, released on March 11, 2026, was meant to make this failure easier to resolve. It added actionable guidance that appears when OAuth login or a connectivity check fails because of an SSL certificate error. The guidance covers corporate proxies and the `NODE_EXTRA_CA_CERTS` environment variable. Ilya should confirm with `claude --version` that he runs 2.1.73 or later, retry the login, and follow the advice in the message, sharing it with the network team if he needs their help.